`shopping-agent/managed-agents` is the directory in Anthropic's commerce-agents GitHub repository that deploys the shopping agent, the customer-facing agent a business embeds in its app, as an Anthropic-hosted agent on the Managed Agents API, which is in beta. Responsibility is split three ways. The platform runs the agent loop and holds the session. The repository supplies the skills, the prompt and the tool contracts. The business keeps its commerce data behind an MCP server that it hosts itself, and the agent sees what that server returns on each call and nothing else.